# Decision guide: choosing, blocking and detecting agents in Claude Code

Claude Code can hand work to agents, also called sub-agents when they run on behalf of the main session. Several controls involve agents or tools, and each answers a different need.

**You want a skill or slash command to run in a sub-agent.** Put `context: fork` in the skill's frontmatter, the configuration block at its top. Claude Code 2.1.0 (January 7, 2026) added it to run skills and slash commands in a forked sub-agent context.

**You want to say which type of agent executes a skill.** Use the `agent` field in the skill, introduced in that same version.

**You want one agent to be unavailable.** Write `Task(AgentName)` with the agent's name substituted. Version 2.1.0 accepted this syntax in settings.json permissions and in a CLI flag:

```bash
claude --disallowedTools "Task(AgentName)"
```

**You want to limit built-in tools in an interactive session.** Choose the `--tools` flag. Its interactive mode support dates from 2.1.0, and it restricted which built-in tools Claude could use. It addresses the tool set, whereas `Task(AgentName)` targets a specific agent.

**You want a startup hook to know the agent type.** A hook is an action tied to a session event, and SessionStart is one such event. Read `agent_type` from its input. Version 2.1.2 (January 9, 2026) added the field with a condition: it was populated if the session specified `--agent`.